**Workspace trust dialog for `claude agents` (Claude Code v2.1.225)**

The workspace trust dialog asks whether a user trusts the directory Claude Code is about to work in. Claude Code v2.1.225 made `claude agents` show this dialog, the same one `claude` shows on startup, before agent view opened in a directory that had not been trusted. Accepting saved trust for that workspace; declining exited without opening agent view. Before this release, `claude agents` opened without asking, so dispatched sessions ran in a directory the user had never been asked to trust. Agent view is in research preview.